**Q: In the copilot-kit-ag-ui finance demo, I believe the chat also shows the agent's web searches and bash commands, not just the chart tools. True?**

A: True. `@ag-ui/claude-managed-agents`, the adapter between Claude Managed Agents and the AG-UI protocol, emits `TOOL_CALL_*` events for built-in tool use as well as for the visual tools. That covers web_search, bash and file operations.

The copilot-kit-ag-ui quickstart (anthropics/claude-quickstarts) handles these events with a wildcard registration of `useRenderTool`, the CopilotKit function that maps tool calls to React components. The registration is in `web/src/viz/renderers.tsx`, and it renders each built-in call as a compact expandable activity row called `ToolActivity`.